A coordinator on a sell-side team has the finished PDF of an anonymous company summary and a list of buyers waiting. She asks whether she can start sending it this afternoon.

According to the teaser skill in the Investment Banking plugin, part of Anthropic's GitHub repository anthropics/financial-services, two things govern distribution of a teaser, the one-page blind profile used to gauge buyer interest before an NDA. The first comes before anything is sent: "Always have the client and legal review before distribution". Both reviews are required every time, so the coordinator has to confirm that each has happened. The second applies as the teaser goes out: the team should track who receives it. The skill's reason is that this list of recipients becomes the outreach log for the sale process.